**A conversation over a deployment plan: one number, two jobs**

Priya operates a self-hosted Claude Managed Agents server. Tomás built a Model Context Protocol (MCP) server, the kind of service that supplies agents with tools, to expose build logs.

**Tomás:** My log tool can send back a lot of text. Is there a ceiling?

**Priya:** There is, at 8 MiB. If your response goes over that size, our server refuses it.

**Tomás:** So the agent gets the first 8 MiB and loses the tail?

**Priya:** No, it gets none of the log. An oversized response is rejected rather than cut to fit, and the model reads an error where the result would have been.

**Tomás:** I thought 8 MiB was a storage figure.

**Priya:** It's both. The same number marks the point above which a response is refused and the most that the server stores of a tool result.

**Tomás:** Then I'll cap my output at 7 MiB, and the model will have the full log to work with.

**Priya:** That cap avoids the refusal, but it doesn't give you the second part. Long results are shortened, so the model might read only some of a 7 MiB log. If the failing lines matter, have the tool return those lines instead of the whole file.

**Tomás:** And if you'd rather not keep megabytes of my logs for every call?

**Priya:** That part is mine to adjust. The MCP server settings include `mcp.max_result_bytes`, and lowering it makes the server store less of each result.